**Five mistaken beliefs about prompt caching on Claude Platform**

Prompt caching reuses an already processed beginning of a prompt, called the prefix. These assumptions about it are wrong.

**"It is switched on everywhere."** That holds for Managed Agents, where caching always runs, entries default to a 5-minute lifetime, and the session's usage reports cache reads and writes. Messages API callers must opt in by setting `cache_control` on the request's top level or on blocks.

**"Only the marked block is cached."** The marked block is where the cached span ends. The span includes everything before it, taken in the sequence `tools`, `system`, `messages`, plus the block itself.

**"The five minutes begin when the answer finishes."** The clock starts when the request that writes or reads the entry starts. A response that streams for 4 minutes leaves roughly 1 minute after its completion for the next request to begin and reuse the prefix.

**"A cache hit always costs a tenth of the input price."** The standard multiplier is 0.1x, but eight models are cheaper. Claude Fable 5.2, Claude Mythos 5.2, Claude Fable 5.1 and Claude Mythos 5.1 bill hits and refreshes at 0.025x base input. Claude Opus 5.6, Claude Opus 5.5, Claude Sonnet 5.6 and Claude Sonnet 5.5 bill them at 0.05x.

**"Caching means my prompts are stored, so zero data retention is off the table."** Prompt caching is eligible for zero data retention (ZDR), though restrictions apply to Covered Models. Neither the prompts nor Claude's outputs are stored. What is kept is KV cache representations and cryptographic hashes, held in memory for the cache's time to live (TTL) and promptly deleted once it expires.